**We have about 40 skills. If I list them all on a Claude Agent SDK subagent, do they all load? And if I leave some off, are those blocked?**

Neither happens. The `skills` field of an `AgentDefinition` is a list of skill names to preload into the agent's context at startup, and at most the first 32 distinct names in the list are preloaded. With 40 distinct names, the last eight aren't preloaded, so put the ones that matter most first. The field isn't an allowlist either: skills you don't list remain invocable through the Skill tool. This TypeScript example uses two made-up skill names:

```typescript
const agents = {
  "database-migration": {
    description: "Plans database migrations.",
    prompt: "You plan safe SQL migrations.",
    skills: ["sql-style", "rollback-checklist"]
  }
};
```